A client has moved house, and a holiday card came back undelivered. The advisor wants to check which address the custodian holds, though his usual prep documents never show one.

Those documents omit it by rule. Schwab returns email addresses, phone numbers and mailing addresses in full. They appear in account profiles, document preferences and the status feed. The Schwab read rules in Anthropic's Claude for Financial Advisors plugin tell Claude to leave these details out of every field and document unless the advisor asked for them.

Asking is what changes the outcome. When the advisor asks what contact details Schwab has on file for a client, the rules tell Claude to give the ones Schwab returned. He can then compare that mailing address with the client's new one.